A nursing-home administrator notices that her week disappears into summaries, trackers and handouts, none of which appear in her job description. She wonders whether other people hand that sort of chore to AI, or whether AI agents mostly serve specialists doing their main job.

Anthropic's article "How people are using Claude Cowork" addresses that question. Claude Cowork brings the agentic capabilities of Claude Code into Claude's chat interface. In a sample of Cowork sessions from May 2026, Anthropic found that roughly half of all usage was "the work around the work." It defined this as "tasks that are part of a broad swath of jobs, but are rarely a person's core responsibility." The half comes from the two largest categories: business process and operations (33.4%) and content creation and copywriting (16.4%). Both figures are shares of sampled sessions.